An IT administrator at a logistics company assigns Claude seats to the dispatch team through Microsoft Entra ID. The seats appear, yet the dispatchers cannot get in when they sign in with their company accounts.

Claude uses email as the primary identifier to match a single sign-on (SSO) login to a provisioned seat, and it requires an exact string match. In Entra ID, SCIM provisioning (which sends accounts to Claude) and SSO authentication are configured in separate places, and each can read the email from a different user attribute. When SCIM pulls one attribute and SSO sends another, even a subtle difference blocks access.

The administrator should compare the attribute mapped to `emails[type eq "work"].value` in the SCIM app with the SSO email claim and make them match. This applies to Claude Enterprise plans and Console organizations that use SCIM provisioning, not Team plans.